**Q: I saw something called "Google Docs" while browsing the Claude marketplace. What is it for?**

Google Docs is a listing in the plugins section of the Claude marketplace, at claude.com/marketplace/plugins/google-docs. It connects Google Docs to Claude so that Claude can both read and edit your documents. The listing's tagline sums up its scope in one line: "Edit, comment on, and summarize your documents." The page has an "Add to Claude" button for adding the connection. Among the abilities that the listing names are summarizing a document, rewriting sections, fixing formatting, and leaving comments, and these apply to documents that you link to.